**Q: Uploaded the wrong file while setting up Managed Agents. How do I remove it?**

Delete it by ID through the Files API, the Claude Platform API for uploading and managing files used as session resources in Claude Managed Agents. The HTTP request is `DELETE /v1/files/{id}`. From the TypeScript SDK, use the beta files namespace:

```ts
await client.beta.files.delete(id);
```

Unsure which file an ID refers to? `client.beta.files.retrieveMetadata(id)`, or `GET /v1/files/{id}`, fetches its metadata so you can check before deleting. Listing files without the `scope_id` filter shows everything uploaded to your account. Once the mistake is gone, send the correct file with `client.beta.files.upload({ file })`.